The first scores are in for a university's course-scheduling agent, and they fall short of the agreed target. The developer wants a routine for closing the gap instead of editing prompts at random.

Anthropic's forward deployed engineering (FDE) playbook of December 2026 calls that routine hillclimbing: iteratively refining agent instructions to improve task performance on a benchmark until it meets the acceptance criteria. A typical iteration has four steps:

1. Run the full set, every case, ideally with several trials each.
2. Read the traces: subject matter experts look at the output and full transcript, including tool calls, reasoning and intermediate results.
3. Cluster the failures into failure modes.
4. Patch the primitives, meaning the system prompt, tools or skills, to close a failure mode.

The team then reruns the full set to confirm the improvement and that nothing else regressed.